**Three questions to ask the identity team before automating Claude Enterprise users**

Before building on the Admin API, find out how much the identity provider controls. Does it add users automatically? That is JIT or SCIM, and creating an invite will fail with 400. Does it decide roles? That is advanced single sign-on (SSO) or advanced SCIM provisioning, where a role update gets 400. Does it decide who belongs to the organization? That is SCIM provisioning, under which removing a member comes back as 400. Each yes rules out one specific write for your Claude Enterprise integration.